The chronology skill in the litigation-legal plugin of Anthropic's claude-for-legal repository tells Claude where to find the case theory before it tags events as 🔴 Key, 🟡 Relevant or ⚪ Background. The location depends on the mode the skill is running in. In `--matter` mode, Claude reads the pivot fact and key facts from the matter's `matter.md` file. In `--documents` mode, it reads them from the `## Case theory` section of the plugin's configuration.